A freelance developer is building a page that walks a landscaping company through its onboarding steps, and he needs to know exactly which HTML to write so it matches the other pages from Anthropic's small-business plugin.

The plugin's house style, kept in `shared/artifact-style.md`, gives the markup for its checklist component:

```html
<div class="checklist">
  <p class="checklist-progress">3 of 9 done</p>
  <label><input type="checkbox" checked disabled> Bank feed reconciled</label>
  <label><input type="checkbox" disabled> Payroll posted</label>
</div>
```

The outer element is a `<div class="checklist">`. Its first child is a `<p class="checklist-progress">` line, and each step follows as a `<label>` wrapping an `<input type="checkbox">`. Every checkbox carries `disabled`, and a completed step carries `checked` as well. He swaps in the landscaper's steps and derives the progress count from those items, because the style file says the count is never hand-typed.